An escape-room puzzle generator has a text area waiting for the agent's reasoning, and it stays empty on every run. Its developer opted in with `event_deltas[]` set to `agent.thinking` on a Claude Managed Agents stream and suspects a parsing bug.

Nothing is broken. Under event deltas (beta), an `agent.thinking` preview consists of the `event_start` alone, a signal that a thinking block has started. No `event_delta` events follow it. The buffered `agent.thinking` event that concludes the preview is a progress signal and holds no thinking content, so there is no text to collect at the end either.

The opt-in suits a status label. In Python:

```python
if event.type == "event_start" and event.event.type == "agent.thinking":
    print("Thinking...")
```

The label can be cleared when the buffered `agent.thinking` event arrives. Incremental text is streamed only for `agent.message` previews.